Besides the skill and version named in the path, a request for one skill version on the Claude API can carry two header values, each a string and neither marked as required. One is `anthropic-version`, which the example requests set to `2026-10-21`; the other is `anthropic-workspace-id`. These are the optional headers of Get Skill Version, the endpoint at `GET /v1/skills/{skill_id}/versions/{version}`.